A game studio wants a release assistant that works with its GitHub repositories and its Asana boards. One developer has started hand-writing wrapper functions around each service.

Claude Managed Agents has a field meant for this. An agent, the persisted configuration created with `agents.create()`, takes an optional `mcp_servers` array that defines MCP server connections. These supply standardized third-party capabilities, with GitHub and Asana as typical examples. MCP tools are a kind of entry in the agent's `tools` array, called `mcp_toolset`.

Two limits shape the design. An agent can list at most 20 MCP servers, and their names must be unique. If the studio connects two servers of the same kind, perhaps one per team, each needs a distinct name. Credentials for MCP servers are referenced per session through the `vault_ids` parameter at session creation.